**How the daily-brief agent gets its network limits, memory and credentials**

The daily-brief agent, a Claude Managed Agents quickstart from anthropics/claude-quickstarts, needs a network allowlist for its sandbox, two memory stores (preferences it can only read, and its own state) and a vault for Slack and GitHub credentials. These come from `environment.yaml`, `memory_store_*.yaml` and `vault.yaml` under `agents/daily-brief/`. The vault file creates an empty container, so a script adds the credentials and attaches the vault after applying every resource file:

```bash
agents/setup.sh
```

To find the resulting resource IDs, look in `claude-lock.json`, written by `ant apply` and git-ignored in this project.